# Comparing Rust, Java, Go and C# clients for Claude Platform on AWS

These four beta clients reach the same platform but expose configuration in different styles. SigV4 below means AWS Signature Version 4 request signing.

**Rust uses `Auth` values.** The client is `aws::Client`. An API key is `Auth::ApiKey`, a named AWS profile is `Auth::Profile`, and an access key with its secret is `Auth::provider()` plus `aws_credential_types::Credentials`. The region is set through `.region()`.

**Java uses methods on `AwsBackend`.** They are `.apiKey()`, `.awsAccessKey()`, `.awsSecretAccessKey()` and `.awsProfile()`, with `.region()` spelled as in Rust.

**Go capitalizes acronyms.** `anthropicaws.NewClient()` creates the client, configured with `APIKey`, `AWSAccessKey`, `AWSSecretAccessKey`, `AWSProfile` and `AWSRegion`.

**C# groups properties in `AwsClientOptions`.** `AnthropicAwsClient` takes `ApiKey`, `AwsAccessKey`, `AwsSecretAccessKey`, `AwsProfile` and `AwsRegion`. Compared with Go, only the letter case differs.

In each language the API key option produces an `Authorization: Bearer` header, while the key pair and the profile lead to SigV4.

**What each build pulls in.** Go and C# need one package each. Rust needs the `anthropic` crate with its `aws` feature, plus `tokio`:

```bash
go get github.com/anthropics/anthropic-sdk-go/v2/aws
dotnet add package Anthropic.Aws
cargo add anthropic --features aws
cargo add tokio --features macros,rt-multi-thread
```

Java needs two dependencies, in Maven as in Gradle:

```xml
<dependency>
    <groupId>com.anthropic</groupId>
    <artifactId>anthropic-java</artifactId>
    <version>3.27.0</version>
</dependency>
<dependency>
    <groupId>com.anthropic</groupId>
    <artifactId>anthropic-java-aws</artifactId>
    <version>3.27.0</version>
</dependency>
```

A Java developer who leaves out `.region()` and expects the environment to supply it must call `AwsBackend.fromEnv()`, the only call that makes the Java SDK read the environment.